Model inference calls, git commands issued mid-session and the event stream to `api.anthropic.com` all come from one process in a Claude Code self-hosted environment (Team and Enterprise plans, public beta, off by default). That process is the child Claude Code process, which the runner spawns for each session. A WebSocket connection from it to `api.anthropic.com`, carrying github.com traffic from `git` and `gh`, indicates a session that uses Anthropic-managed git. Behind a self-hosted Agent Proxy, the proxy relays GitHub traffic in place of that WebSocket.